The connection to app.apptweak.com in AppTweak's developer plugin for Claude comes from a component called the AppTweak API MCP. Listed beside it is a second component, apptweak-api-guidance, whose job is to explain the two AI plugins that AppTweak offers. These two components are the contents that the Claude marketplace shows for the plugin named AppTweak API.